The Parallel plugin for Claude lists six skills under "What's included": `migrate-to-parallel`, `parallel-api`, `parallel-cli-setup`, `parallel-data-enrichment`, `parallel-decide` and `parallel-deep-research`. It also includes `parallel-subagent`, which runs parallel-cli commands and returns their output. The plugin as a whole provides web search, web research and web scraping for public pages.